**Q: How production-ready is the `fallbacks` request field on Claude Models on Google Cloud (Anthropic managed)? Should I use it or go straight to SDK middleware?**

You can use it, as long as you treat it as a beta. Server-side `fallbacks` are offered in beta on this Anthropic-operated platform, and that includes the `"default"` form on Claude Sonnet 5.5. The beta name for the `"default"` form is `server-side-fallback-2026-07-01`.

Write the code so that the field is easy to remove. If the API rejects `fallbacks`, drop it from the request and use the SDK's `BetaRefusalFallbackMiddleware` in its place. Don't confuse this platform with Google's Vertex AI, where server-side `fallbacks` are not supported at all.